The server-side agentic loop, where the Claude API executes server tool calls, works in a batch the same way it works in a synchronous request, except that its per-turn iteration limit is higher. Reaching that limit ends the response with `stop_reason: "pause_turn"`. To resume, submit a follow-up request containing the content that came back. When the request enables Resumable Messages, a beta feature, the result is continued in a later batch instead, and its resumption token is sent together with the paused content.